Kofi's customer success team keeps a spreadsheet column for each user profile's program status, and someone rechecks the whole list every morning. He would rather revisit only the profiles that changed.

In the Claude API's webhooks, currently in beta, the `user_profile.program_status_updated` event signals such a change. Its data type is `BetaWebhookUserProfileProgramStatusUpdatedEventData`, and it arrives in the `data` field of a `BetaWebhookEvent`:

```json
{
  "type": "user_profile.program_status_updated",
  "organization_id": "<organization ID>",
  "user_profile_id": "<user profile ID>",
  "id": "<user profile ID>"
}
```

The `user_profile_id` field is the ID of the user profile that triggered the event, so Kofi's handler uses it to flag the right spreadsheet row for review. The object's only other fields are `type`, `organization_id` and the deprecated `id`. It identifies which profile changed without including the new status, and it has no `workspace_id`.